**If Claude Managed Agents denies a custom tool call, do I owe it an error result from C#? And what about a permission value I don't recognize?**

A denied call needs nothing from you, since the server answers it. For a `BetaManagedAgentsAgentCustomToolUseEvent` in Claude Managed Agents (beta), read the permission from the stream event `e` and branch on it. `"allow"` means run the tool now, and `"ask"` goes to your approval flow. Any other value should halt the client with an error instead of running the tool.

```csharp
string? permission = e.EvaluatedPermission?.Raw();
if (permission == "allow") await Run(call);
else if (permission == "ask") { /* get a decision, send a confirmation */ }
else if (permission != "deny")
    throw new InvalidOperationException($"Not running {call.ID}: its permission is '{permission}'");
```

`call` is the custom tool use event, and `Run` is your method that executes it and sends the result.